**Security briefing: the session cookie in the road trip planner quickstart**

*Subject.* The road trip planner is a Next.js chat in Anthropic's claude-quickstarts repository that runs on Claude Managed Agents sessions. It uses two agents: a planner that handles trips and a reviewer that the planner coordinates.

*How sessions start.* After `npm run dev`, the app is served at http://localhost:3000. Loading the page creates one session for that browser and stores its ID in a cookie named `roadtrip_planner_session_id`. Creating it at load time means the sandbox is already warm when the first question arrives.

*The risk.* The cookie's value is placed directly into an API path, and the Anthropic credentials held by the server are able to read every session in the workspace. For that reason the app regards the cookie as input, and every route checks it.

*The control.* The function `ownedSession()` in `src/lib/client.ts` accepts a session only if all three conditions hold:

- the session ID resolves;
- the session belongs to the planner agent recorded in `claude-lock.json`, the lockfile of resource IDs written by `ant apply`;
- the session is still live.

A session ID copied in from a different app is answered with a 403.

*The reviewer.* The reviewer's agent ID is never accepted. Its threads exist inside the planner's sessions, and the browser has no way to address them.